**Four ways to protect a Zoom webhook endpoint**

Preventing replay attacks on a Zoom webhook endpoint calls for checking the request timestamp. Three other measures accompany that one: signatures should always be verified, only HTTPS endpoints should be used, and the webhook secret, which is the key for computing signature hashes, should be kept secure. These four recommendations are the security best practices named by the partner-built Zoom plugin for Claude, in its webhook verification reference at `skills/webhooks/references/verification.md`.